A colleague's notes say "create the workspace, add the bucket afterward." The developer of a semiconductor distributor's internal datasheet assistant nearly follows them, then remembers that her organization has a Legacy Zero Data Retention (ZDR) arrangement.

With Legacy ZDR, Enterprise Frontier Safeguards (EFS), in beta on Claude Platform on AWS, reverses that order. She adds the bucket first and checks that it passes **Test setup**. After reading up on turning on EFS for a workspace, she creates a new one on the Workspaces page (https://platform.claude.com/settings/workspaces), selecting the **Enterprise Frontier Safeguards** card and picking her bucket under both storage settings as she creates it. The timing matters because the Claude Console doesn't allow that card to be selected for an existing workspace on **Legacy ZDR**.